**Q: I attached a memory store to my Claude Managed Agents deployment and figured it would be read-only unless I said otherwise. Is that right?**

It's the reverse. In the Claude Managed Agents beta, the `access` field of a `memory_store` resource defaults to `read_write`. To mount the store as a read-only filesystem, set `access` to `read_only` explicitly:

```json
{
  "type": "memory_store",
  "memory_store_id": "memstore_...",
  "access": "read_only"
}
```

This entry goes in the deployment's `resources` array, and the store is attached to each session created from the deployment. The `memory_store_id` starts with `memstore_` (replace the dots with the rest of your ID), and the store must belong to the caller's organization and workspace.